**Q: Our users sign in through Ping just fine, so why does Claude say they don't have a seat? They're provisioned, I can see them.**

A successful sign-in at Ping Identity is only half of what Claude needs. Claude matches an SSO login to a provisioned seat using email as the primary identifier, and the two values have to be an exact string match: the email that SCIM provisioning sent and the email that SAML/OIDC SSO asserts at login. PingOne and PingFederate let SCIM and SSO draw from different user attributes, and when they do, different emails reach Claude and access is blocked. This affects Enterprise plans and Console organizations that use SCIM provisioning. Compare the source attribute behind each of the two mappings.